**Briefing: Anthropic's case for fewer subagents**

On October 22, 2026, Anthropic published "Building agents: When to fold subagents into your main agent loop," a Claude Platform article by Diane Sarkis. It argues that an agent built with fewer subagents, relying instead on progressively disclosed context and tools, can gain quality while losing cost and latency.

*The term.* A subagent is an agent that has its own context window, tools, and instructions and is orchestrated by a coordinator. The article still treats subagents as a core component of agent design, effective at verification, parallel work, and modular permissioning. Anthropic uses them in many of the agents it builds on Claude Platform, including its multi-agent research system.

*The finding.* Anthropic's Applied AI team found a pattern of enterprise deployments that benefited from folding routers, planners, and domain subagents into the main agent loop. Its comparisons across several enterprise deployments covered three designs: one prompt for everything, subagents, and a single agent with skills. The single agent with skills frequently beat the other two on quality, and often did so at a lower cost and latency per task.

*Customer cases.* One company had a dozen specialist subagents inside its customer-facing agent. It found that they made a consistent on-brand experience difficult to maintain and added latency that hurt the user experience. One customer that evaluated its multi-agent harness against a single agent loop saw a roughly 2x faster runtime with the single loop.

*The tooling.* Teams whose Claude Platform agent includes multiple subagents can use Anthropic's migration kit to see which ones may make sense to fold in. The kit runs a guided workflow that identifies the agent's patterns, evaluates alternatives, and verifies the best approach. Its demo can be tried on a mock system first.